Tomás patches a script inside a custom skill for Claude (a folder of his firm's expertise) by splicing in text with Python. A teammate may have reorganized the file, and he fears the new block will land in the wrong place.

The Claude Cookbook custom skills notebook guards the same kind of edit to `interpret_ratios.py`. It looks for the insertion point with `content.find(...)` and writes only when the result is not `-1`:

```python
insert_pos = content.find(end_marker)
if insert_pos != -1:
    new_content = content[:insert_pos] + healthcare_benchmarks + content[insert_pos:]
    with open(interpret_file_path, "w") as f:
        f.write(new_content)
else:
    print("The file structure may have changed.")
```

`content` is the file's text, `end_marker` stands for the braces closing the `BENCHMARKS` dictionary, and `healthcare_benchmarks` is the block being added. When the marker is missing, the warning prints and the file stays unmodified.